A café owner has two awkward messages. One is a thread that is mostly a payment receipt but ends with a question for her. The other is a newsletter written by a friend who roasts coffee nearby. The triage rules of the inbox-manager skill in Anthropic's Small Business plugin cover both. When a thread holds both a receipt and a question, the question wins, because mail is bucketed by what the owner has to do and not by what the email mostly is. The thread is therefore not filed away as a receipt. The friend's newsletter still goes to "Handled," the bucket for mail like receipts and newsletters that is reported only as a count, since knowing the sender does not make it actionable.